**I ran `claude plugin init` inside our team's repo, expecting everyone to get the plugin. Nothing appeared in the project. Where did it go?**

It went to `~/.claude/skills/`, your personal skills directory. That is where `claude plugin init` writes a Claude Code plugin, and all of your own projects on that machine share the directory.

For a plugin that loads for everyone working in one repository, build the same layout yourself inside the project, manifest included:

```
<project>/.claude/skills/<name>/.claude-plugin/plugin.json
```

The folder `<project>/.claude/skills/<name>/` is the plugin, and it must include that `.claude-plugin/plugin.json` file. Be aware that Claude Code loads plugins shared through a repository only under certain conditions, so check those conditions before you count on teammates seeing it.